# Worked example: testing a Zoom Video SDK web app on Safari

A developer builds a browser video app with the Zoom Video SDK for Web, Zoom's toolkit for customized video applications, and tests it on Safari. Four problems come up. Each is resolved with the Video SDK web reference from the partner-built Zoom plugin for Claude in anthropics/knowledge-work-plugins.

**The signature request fails.** The page is served over HTTPS and asks an HTTP backend for the signature that `client.join(topic, signature, userName, password)` takes as an argument. The browser reports a CORS (cross-origin) error. This matches a cause that the reference gives, an HTTPS frontend calling an HTTP backend; a backend on a different origin is the other. The developer chooses the recommended solution, an nginx proxy to the same origin. The listed alternatives are CORS configuration on the backend with explicit origins and HTTPS on both frontend and backend.

**The microphone does not work.** Following the reference's suggestions, the developer checks permissions under Settings → Privacy → Camera/Microphone and closes another app that was using the device. Trying a different browser is the remaining suggestion.

**Screen sharing is uncertain.** The compatibility table marks Safari with a warning at 15+, and the Safari notes say that screen sharing requires macOS 15+. Chrome 80+, Firefox 75+ and Edge 80+ are marked as supported for this feature.

**Virtual background is unavailable.** The reference lists virtual background as not supported on Safari. To test the feature, the developer moves to one of the browsers where it is supported: Chrome 80+, Edge 80+ or Firefox 90+. The Firefox minimum here is higher than the 75+ listed for screen sharing.